**Our forward proxy is getting a new CA. What happens with the MCP tunnel images?**

*The network team is rotating the certificate authority on our forward proxy next month. We run Claude Enterprise MCP tunnel stack images that we built with the current CA inside. How should we handle the switch?*

Plan on two builds, one on each side of the change.

Before the CA changes, put both the old and the new certificate in `forward-proxy-ca.crt`. Build the images, pin their digests, and apply the change to the running install. This transition is the only time that the file holds two CAs.

Once the forward proxy's CA has changed, leave only the new certificate in `forward-proxy-ca.crt`, and then build, pin, and apply a second time.